With three dismissals pending and a crowded calendar, a general counsel at a logistics company asks whether an automated check of each file could let her team skip the usual meeting with HR and the employee's supervisor.

The answer in the README of the `employment-legal` plugin, part of Anthropic's Claude for Legal, is no. It states that termination review is "NOT a replacement for the conversation with HR and the manager." The README describes the review as a checklist "that catches the thing everyone forgot."

Her team can therefore run the skill, which performs termination review with high-risk flag detection, and still hold the meeting:

```
/employment-legal:termination-review
```

What comes back is a draft for attorney review, not a legal conclusion. A lawyer reviews it, verifies it and decides.